While drawing up a list of models her AWS account needs, Sofia, a cloud engineer at a furniture retailer, remembers that Claude Code has a second, lighter model for side jobs. She hasn't configured any model names and wants to know which one to put on the list.

Claude Code calls this the small/fast model, and background tasks such as session title generation use it. On the Amazon Bedrock Invoke API, with no pinning variables set, the small/fast model is Sonnet 5.6. For a `us-*` region like Sofia's, an example ID is `us.anthropic.claude-sonnet-5-6`.

Her list needs one caveat: on the Invoke API, the region can keep her on an older model version, so Sonnet 5.6 is not guaranteed everywhere. Pinning variables are the `ANTHROPIC_DEFAULT_*_MODEL` environment variables, and this default describes the case where none of them is set.